**Onboarding memo: our style-guide store and our scratch store**

Welcome to the team. Our agents run on Claude Managed Agents (beta) in self-hosted sandboxes, where the SDK's `EnvironmentWorker` copies each attached memory store into a directory under `/mnt/memory/` and syncs it with the store that Anthropic holds. We attach two stores, and they behave differently.

**The style guide** is attached with `access: "read_only"`. If the agent calls `write` or `edit` under that directory, the tool refuses and returns an error. Those refusals are the only memory errors an agent ever receives. The memory-store endpoints enforce the rule as well, rejecting any write made with the session's `secret`.

You may still find a modified style-guide file inside a running sandbox. The explanation is `bash`, which isn't blocked from changing those files locally. Such an edit goes nowhere: a read-only store uploads nothing, and the next remote change overwrites the local copy.

**The scratch store** is writable, and several sessions use it. Don't read a successful `write` or `edit` as proof that the text was kept. When the same file changed remotely since the last sync, the worker takes the store's version at the next sync, replaces the local file and logs a warning. The agent isn't told, though it can re-read the file and re-apply the change. Look in the worker log when a note vanishes.

**Deletes** in the scratch store follow the worker's `memory_sync_deletions` option (`memorySyncDeletions` in TypeScript, `MemorySyncDeletions` in Go). Two values keep deletes from reaching the store. `"disabled"` never deletes. `"log_only"` runs the same checks as the default, `"enabled"`, and logs what it would have removed. We run `"log_only"` so that we can audit those lines before trusting `"enabled"`.